**Briefing: archived files and cloud recordings carry separate Zoom scopes**

*Basis.* The granular scopes reference in the partner-built Zoom plugin (Anthropic's knowledge-work-plugins repository) lists OAuth scopes for each Zoom API endpoint. Under Zoom Meeting it treats Archiving and Cloud Recording as two groups.

*Deletion.* Removing a meeting's archived files is listed with one scope only, `archiving:delete:archived_files:admin`. Cloud recordings have two deletion scopes: `cloud_recording:delete:recording_file` for one file and `cloud_recording:delete:meeting_recording` for the recordings of a meeting or webinar. Each of those two also comes with `:admin` and `:master` variants.

*Auto-delete.* An archived file's auto-delete status is changed with `archiving:update:archived_file_auto_delete_status` or the same name ending in `:admin`.

*Recovery.* The Cloud Recording group has two recovery endpoints. `cloud_recording:update:recover_meeting_recordings` covers a meeting's recordings, and `cloud_recording:update:recover_single_recording` covers one recording. Both are offered with `:admin` and `:master` suffixes too.

*Reading archives.* Fetching the archived files of one meeting takes `archiving:read:archived_files` or its `:admin` variant. The endpoint that lists archived files appears only as `archiving:read:list_archived_files:admin` and `archiving:read:list_archived_files:master`. Statistics on archived files are admin-only in the reference, under `archiving:read:archived_file_statistics:admin`.

*Naming exception.* The archive token for local archiving belongs to the Archiving group but carries the `meeting` prefix: `meeting:read:local_archiving_token:admin`. Together with statistics and deletion, it is one of three archiving endpoints listed solely with an admin scope.